Leaving the network configuration out when you create a cloud environment for Claude Managed Agents (beta) carries a risk: the result might be `unrestricted`. Avoid that by stating the mode explicitly every time and listing just the hosts your agent requires. This Python SDK call allows a single help center host:

```python
environment = client.beta.environments.create(
    name="support-agent",
    config={
        "type": "cloud",
        "networking": {"type": "limited", "allowed_hosts": ["help.example.com"]},
    },
)
```

The fields doing the work are `networking`, spelled `Networking` in C# and Go, and `allowed_hosts`, spelled `allowedHosts` in Java and PHP and `AllowedHosts` in C# and Go.